**I assumed `CLAUDE_CODE_DISABLE_1M_CONTEXT=1` overrides every other context option in Claude Code. So why am I told my session can grow past 200K? I do have some betas turned on.**

That assumption doesn't hold when a beta asks for the larger window. If you request a `context-1m` beta through the `ANTHROPIC_BETAS` environment variable or the `--betas` flag, Claude Code still asks the API for the 1M window on a model that accepts that beta. When nothing compacts the session at 200K, Claude Code warns that the 200K limit isn't enforced, even though `CLAUDE_CODE_DISABLE_1M_CONTEXT=1` is set.

To get the cap, give auto-compaction an explicit threshold:

```bash
export CLAUDE_CODE_AUTO_COMPACT_WINDOW=200000
```

The `autoCompactWindow` setting with the value `200000` does the same job.